The connection from proxy to upstream MCP server, the last layer of a request through an MCP tunnel on Claude Platform (research preview), supports IPv4 only. The server therefore has to be reachable from the proxy at an IPv4 address. The egress range listed in the tunnel's network requirements for cloudflared to reach the tunnel edge describes a different hop and does not define what the proxy can dial upstream.